**Phase events have no name. How do I label and pair them?**

*My Managed Agents progress UI receives `workflow_run.phase_started` and `workflow_run.phase_ended`, but all I see are IDs.*

In Claude Managed Agents (beta), a phase is a named stage of a workflow run, and neither phase event includes that name. Both include `workflow_run_phase_id` (Java: `workflowRunPhaseId`; PHP: `workflowRunPhaseID`; C# and Go: `WorkflowRunPhaseID`). Look it up among the `id` values in the `phases` list of the run's `workflow_run.created` event, and allow for a phase that isn't listed.

For pairing, use `phase_started_id` on the end event (Java: `phaseStartedId`; PHP: `phaseStartedID`; C# and Go: `PhaseStartedID`). Its value is the `id` of the start event that it closes.